Of the 10 findings that a prompt audit produced for a sample support-desk agent, only one was labeled an outage; the rest were classed as quality issues. The difference was that this problem stopped the request code from running against its own target model, Claude Opus 5. The audit came from a Claude Code command that checks prompts and request code for text written for another model:

```text
/claude-api prompt-audit
```

The cause it identified was `budget_tokens` in the request code, which draws a 400 error from Claude Opus 5.